Claude Code is Anthropic's terminal-based coding assistant. It runs directly in the command line, which puts Claude in the terminal, ready to help with whatever coding task or project a developer is working on. After installation, a developer starts it by running `claude` in the terminal. Its tools cover the development workflow: it works with project files, runs commands, reaches the web and gains further tools from connected MCP servers.